**Why would a session freeze the moment Claude tries to page through a file with `less`?**

`less` waits for keyboard input, and a Claude bash tool session cannot run any command that waits on stdin (standard input). The `vim` editor and password prompts fail for the same reason. A command that never completes blocks the session indefinitely, so give each command a deadline. Once it passes, stop the shell and everything the command started, restart the session, and report the failure with `is_error` set to `true`:

```json
{
  "role": "user",
  "content": [
    {
      "type": "tool_result",
      "tool_use_id": "toolu_01A09q90qw90lq917835lq9",
      "content": "Error: command did not finish within 30 seconds",
      "is_error": true
    }
  ]
}
```